**How do I change or wipe the default Claude Code managed settings via the API?**

Use Update RBAC Group Default Claude Code Managed Settings, a beta organization endpoint of the Claude API:

```
POST /v1/organizations/claude_code/managed_settings/rbac_group_default
```

This one endpoint sets the default Claude Code managed settings, replaces them, or clears them with `null`. Clearing therefore happens through the `POST`, whereas an individual RBAC Group's settings are removed with `DELETE /v1/organizations/claude_code/managed_settings/rbac_groups/{rbac_group_id}`. The defaults are what members receive in `rbac_groups` mode when they belong to no RBAC Group in `rbac_group_order`, the organization's RBAC Group order.